Dropping a thinking block, in the Claude API's preserved thinking feature, leaves your messages untouched. A thinking block is reasoning from an earlier turn that your code resends, and the API drops it when the current model can't use it. The drop isn't counted as a change to the conversation, so blocks from both models remain valid through a switch and a switch back. Permanent loss in a model switch happens only when your own code removes the reasoning.